Three net-negative iterations in a row followed when extra rounds of doc refinement were piled on past a certain point, leaving the docs longer without improving them. A second attempt, moving the adversarial reviewer that challenges the agent's answers onto a cheaper model to reduce latency, gave up most of the accuracy gains and delivered no real speedup. Anthropic's data team reported both failures from its Claude analytics work on June 3, 2026, as examples from the short list of unsuccessful experiments it advises teams to keep so nobody repeats them.